An interior stylist, Fenna, wants a materials spreadsheet polished enough to show a client. She typed "Create a spreadsheet" into Claude, received something functional but plain, and began restyling the cells by hand.

A bare request like that might lead Claude to default to basic formatting. Claude can produce much higher design quality, but it needs explicit prompting that design matters alongside functionality. Fenna rewrites her request to say so and names the elements she wants: custom typography, a specific color palette, color-coded priorities, clean section headers, and tight visual hierarchy. The Claude Academy renovation prompt does this by asking for Garamond headers, Inter body text, and the aesthetic's color palette incorporated into the workbook.